**Everyone on my team has moved to Chat and Cowork unified, so I expected chat and Cowork to read zero in the Claude Enterprise Analytics API. Why is there still activity?**

Moving to Chat and Cowork unified (Cowork's features inside claude.ai chat) shifts most activity to the `chat_cowork_unified` product value, but not all of it. Some activity from those users, voice mode being one example, can still be reported under chat or Cowork.

Transition days add another cause. On the day a user starts using the unified experience, their activity can be split between products, and the same can happen on the day it is turned off for them. How the activity splits is not guaranteed, so avoid writing logic that depends on a particular division for those days.